Priya, a backend developer, picked a model with `/model` in Claude Code and let a long refactor run without approving each step. She sees a short pause before many shell commands and assumes her chosen model is simply slow.

The pause can come from auto mode, the permission mode in which a classifier model reviews actions instead of the user. Each of Claude Code's own classifier requests sends a portion of the transcript plus the pending action, which adds a round-trip before the action executes. These requests can also run on a model other than the `/model` selection, so Priya shouldn't assume that the model writing her code is the one reviewing it. The round-trip is the cost of having background safety checks in place of permission prompts.